**Case study: reconciling workspace limits after two companies merge**

After a merger, one platform team inherited two Claude Console organizations and had to learn which workspace rate limits had been set deliberately. It used the Rate Limits API, part of Anthropic's Admin API.

The first pass called the workspace endpoint with default behavior. That response holds only overrides, the values stored on a workspace, each with `source` equal to `{"type": "workspace"}`. The team compared these against what each company's provisioning automation expected and listed the mismatches.

The second pass added `include_inherited=true`. Values that a workspace takes from its organization appeared alongside the overrides, distinguished by `source` of `{"type": "organization"}`. They had been missing from the first pass because inherited values are returned only with that parameter.

Joining the two organizations' data needed a stable key. A draft script matched on labels such as `Claude Sonnet 4.x`, but `display_name` is display-only and might change. The entry-level `id` was no better, since it differs for each organization, and `models` shifts when Anthropic moves a model between groups. The team settled on the `id` inside `group`, which is the same in every organization and on every workspace override and never changes.

The acquired codebase used four languages, so the team recorded where each SDK keeps the two resources:

- **TypeScript:** `client.organization.rateLimits` for the organization, `client.organization.workspaces.rateLimits` for workspaces.
- **C# and Go:** `client.Organization.RateLimits` and `client.Organization.Workspaces.RateLimits`.
- **PHP:** `$client->organization->rateLimits` and `$client->organization->workspaces->rateLimits`.